Anthropic's computer use reference implementation is a complete working example of Claude operating a desktop, published at github.com/anthropics/claude-quickstarts under `computer-use-demo`. It contains four things:

* `Dockerfile`: a containerized environment suitable for computer use.
* `computer_use_demo/tools`: implementations of the computer use tools.
* `computer_use_demo/loop.py`: an agent loop that calls the Claude API and runs the tools.
* A web interface for the container, the loop and the tools.